**Q: Claude for Outlook got interrupted while sorting my inbox. If I reopen the pane and wait, it'll pick up where it left off, won't it?**

It won't. Once Claude for Outlook stops, it does not carry on by itself. When the pane opens again, your most recent chat usually reappears, though the final part of it may be missing, so the chat may not show everything that happened. Look at your mailbox to see what Claude had already done, for example which emails it moved or flagged. Then send your request again. Pin the pane with the pin icon at its top before you resend, so switching emails does not close it.